People who keep product data in Mixpanel and want to query it, analyze it or manage it from within Claude have a marketplace option for doing so. That option is the Mixpanel connector, which appears on claude.com at claude.com/marketplace/plugins/mixpanel-connector under the name Mixpanel and brings that data directly into Claude.